Graphify, a plugin that lets Claude explore indexed repositories, returns results that reflect the coverage of the indexed graph. Its Claude Marketplace listing gives two specific cautions. Semantic symbol matches are suggestions. Impact results and test results, meaning findings about what a change likely affects and which tests are related, are not guarantees of complete coverage.